# Incident write-up: only the first idle of each session reached users

This is a hypothetical incident in a Python service that receives Claude Managed Agents webhooks.

**Impact.** Users were told the first time their session waited for input. Later waits in the same session produced no notification.

**Background.** Anthropic sends a `session.status_idled` webhook when the agent awaits input, such as a tool approval or the next message. Deliveries can be retried, so the service kept a set of IDs it had already handled.

**Cause.** After verifying each request with `client.beta.webhooks.unwrap()`, the handler did this:

```python
if event.data.id in seen:
    return "", 204
seen.add(event.data.id)
```

The body has two fields called `id`, with different meanings. The top-level one (`whe_...`) identifies the event. The nested `data.id`, which is deprecated, holds a resource ID such as `session_01XYZ...`. By remembering the nested value, the service treated every later idle of a known session as a duplicate.

**Fix.**

```python
if event.id in seen_event_ids:
    return "", 204
seen_event_ids.add(event.id)

data = event.data
if data.type == "session.status_idled":
    session = client.beta.sessions.retrieve(data.session_id)
    notify_user(session)
```

The top-level `id` is assigned per event, so retries of one event carry it unchanged and are still suppressed, while a second idle arrives as a separate event and gets through.

**Related cleanup.** The old code also passed `data.id` to the session lookup. That had worked, because in an idled-session payload `data.id` and `data.session_id` contain the same session ID. It was replaced anyway: once `data.type` is known, the resource is fetched through the ID field that bears its name, here `data.session_id`, and the deprecated field is left unread.